Priya runs a two-person web studio and hosts most client sites on Netlify. She already writes code with Claude Code, and she wonders whether there is a ready way to give it working knowledge of her hosting platform so she does not have to explain it in every session.

The Claude plugin marketplace lists a plugin for this called Netlify Skills. It is a plugin for Claude Code, and its listing says it "Provides comprehensive Netlify platform knowledge directly in Claude Code." The short description names functions, edge functions, blobs, database, image CDN, forms, config and CLI among its subjects. Because the knowledge arrives inside Claude Code itself, Priya installs Netlify Skills and then asks Claude for help with whichever Netlify feature a client project needs.